In late March 2026, an engineering manager at a game studio heard that Claude Code could now decide permissions by itself. His studio was on the Enterprise plan, while a friend's startup used the Team plan. He wanted to know who could try it first, and with which models.

The feature was auto mode, a Claude Code permissions mode in which Claude makes permission decisions for the user while safeguards check actions before they run. At its launch on March 24, 2026, Anthropic offered it as a research preview on the Team plan, so the friend could use it that day. Anthropic said it would roll out to the Enterprise plan and to API users in the coming days, which meant the manager's studio would wait briefly. It worked with both Claude Sonnet 4.6 and Opus 4.6.